The `user.interrupt` event has session-wide scope by default in Claude Managed Agents (beta) multiagent sessions. With no `session_thread_id`, it interrupts each thread that has not been archived, and the primary thread is one of them. It should not be read as a stop for the primary thread alone. In Python:

```python
client.beta.sessions.events.send(
    session.id,
    events=[{"type": "user.interrupt"}],
)
```

When dynamic workflows are on (workflow runs that handle work with many pieces), open runs and their threads respond according to interrupt rules of their own.